A 404 from Set Workspace Rate Limits, the write endpoint of Claude Platform's Rate Limits API, has two possible causes: the workspace wasn't found, or `rate_limit_id` (the path parameter that identifies the rate limit group) names a group that the workspace can't use. A 400 from the endpoint also has two: the request is invalid, or the workspace is archived. The endpoint is `POST /v1/organizations/workspaces/{workspace_id}/rate_limits/{rate_limit_id}` and is unavailable on Claude Platform on AWS.